A security team doing defensive cybersecurity work needed an invitation to use the research preview that Anthropic announced for that purpose on April 7, 2026. The preview was gated, with no access other than by invitation, and it formed part of an effort called Project Glasswing. Its name was Claude Mythos Preview.